**Q: Full tool list for the lemlist plugin in the Claude marketplace?**

The lemlist listing in the Claude marketplace on claude.com names ten tools, in this order:

- `create_campaign_with_sequence`
- `get_campaign_details`
- `get_campaign_sequences`
- `get_inbox_conversations`
- `get_lemleads_filters`
- `get_settings`
- `lemleads_search`
- `load_skill`
- `push_leads_to_contacts`
- `search_help_center`

Five of the ten names begin with `get_`, and the other five are `create_campaign_with_sequence`, `lemleads_search`, `load_skill`, `push_leads_to_contacts` and `search_help_center`. The listing gives the tools by name only. It describes the plugin as a whole as a way to manage lemlist campaigns, search leads and analyze performance through natural conversation.